Some Claude Managed Agents clients launch a custom tool the moment an `agent.custom_tool_use` event shows up in the stream and never look at the call's permission outcome. A program written that way suits only one kind of tool: the kind whose permission is `always_allow`. In the Managed Agents beta, a custom tool gets that permission by default when it is created through the API.